**Deploy-notes script needs a bearer token. Where does the CLI keep mine?**

*My bash script posts to the Claude API over plain HTTP. Should it dig through the `ant` CLI's files to find whatever credential I got at login?*

Skip the file hunting and ask `ant`, the command-line tool for the Claude API, to print the token:

```bash
TOKEN=$(ant auth print-credentials --access-token)
```

The output is the access token of the active profile. When that token has already expired, or is close to expiring, the command refreshes it before printing. Your script then sends the value as `Authorization: Bearer $TOKEN`. This relies on credentials from `ant auth login`, so it suits a script you run yourself. A script that runs in CI should authenticate with Workload Identity Federation.